A junior buyer needs to ask two vendors to restate their incomplete quotes, and he wants to read exactly what would go out before sending anything. On the bid comparison page of Claude for Manufacturing's supplier-quote-request skill, draft supplier emails are the fourth part. They are not sent, they appear expanded, and they are never inside a collapsed section. Each supplier gets one card showing the supplier, the recipient, the subject, the full body, and the draft's status, which is HELD or SENDABLE. When no recipient is on file, the card shows this placeholder:

```
[recipient: not on file]
```

The buyer can see from the page which drafts are held, which are sendable and which still lack a recipient. The drafts sit below the recommendation and the comparison table.